**React pattern for the local user's video (Zoom plugin, Video SDK Web reference)**

The React pattern in the partner-built Zoom plugin's Video SDK Web reference attaches the local user's own video inside a `useEffect` hook whose dependencies are `[isVideoOn, stream, currentUserId]`. It acts only when all three values are set. It then attaches the video at `VideoQuality.Video_360P` through the media stream and appends the returned element to the container held by `containerRef`.

```typescript
// When your video turns on
useEffect(() => {
  if (isVideoOn && stream && currentUserId) {
    const attach = async () => {
      const element = await stream.attachVideo(currentUserId, VideoQuality.Video_360P);
      containerRef.current?.appendChild(element);
    };
    attach();
  }
}, [isVideoOn, stream, currentUserId]);
```